**Q: I thought Claude would automatically give me its boldest design work, but my impact deck looks safe. Is that the limit?**

It isn't the limit. When the Claude app designs files such as Excel dashboards and PowerPoint decks, it defaults to professional but conservative aesthetics. If visual impact matters, give specific direction on color palette, typography and hierarchy. Prompts like these ask for elevated design:

- "Choose a sophisticated color palette with unexpected combinations that still feel trustworthy."
- "Use premium typography with strong hierarchy—this should look expensive."
- "Design like you're preparing this for a major foundation's investment committee."

Wording about quality also counts. Including phrases such as "consulting-grade quality" or "portfolio-worthy execution" in your prompt activates higher design standards.